The Scientific Problem Selection skill for Claude is designed for scientists and engineers who want to deliberate carefully on selecting and refining a scientific problem. It is not limited by seniority, since it is intended for any career stage. Nor is it tied to a particular field, because it applies to any domain of research.